**A team lead's questions about Claude Academy's "AI capabilities and limitations"**

*Some of my people have never used an AI tool. Can they still take it?*
Yes. Nothing has to be completed beforehand, and the course expects neither a technical background nor prior experience with AI tools.

*Does it suit a mixed group?*
It is written for anyone who uses generative AI at work or in study, or is about to start. Team leads, knowledge workers, students and educators all get the same core model, because the properties it describes don't change across use cases.

*How is it laid out?*
There are six sections. "Getting started" opens with three lessons. Four sections of two lessons each follow, named for the four properties: Next Token Prediction, Knowledge, Working Memory and Steerability. "Putting it all together and next steps" closes the course with three more lessons.

*Is it all reading?*
No. Each section combines a brief explanation with a hands-on exercise.

*Our work is messier than a single concept. Does the course deal with that?*
The final section does, on the premise that real tasks rarely test one property at a time. It gives two cases of properties colliding. Reviewing a long contract puts strain on working memory, meaning what the model is attending to right now, while also reaching beyond the model's knowledge. A vague creative brief tests steerability, the control that instructions provide, at the very point where next-token prediction wants to supply something plausible.